**Auto-memory loading in Claude Code 2.1.284**

Auto-memory loading, the step in which Claude Code brings `MEMORY.md` and recalled memory notes to Claude, was improved in version 2.1.284. Two kinds of content are neutralized: invisible characters, and tags that imitate Claude Code's own markup. The neutralizing applies to both `MEMORY.md` and recalled memory notes, and it happens before that text reaches Claude.